**`/bug` looks different in VS Code**

*Used `/bug` in the Claude Code terminal before. Ran it in the VS Code extension today and got some other dialog. Broken?*

That's expected. Inside the Claude Code VS Code extension, `/bug` opens a feedback dialog that belongs to the extension. It takes the place of the usual report flow, in which you choose how much session history to include and confirm on a consent screen. The extension's dialog requires Claude Code v2.1.229 or later, so if a teammate running `/bug` in VS Code sees something other than what you see, compare your Claude Code versions first.